# Study notes: Claude models grouped by batch price, then split by cache and speed pricing

Models that share a Batch API rate do not always share their other prices. The Batch API is Claude's asynchronous, half-price route for large request volumes. A cache hit is a read of stored prompt content, priced as a multiple of base input. Figures are per million tokens, and the hit prices are standard (non-batch) prices.

**Batch $1 input / $5 output: Claude Sonnet 5.6, 5.5 and 5.** Hits on Sonnet 5.6 and 5.5 use 0.05x and cost $0.10. Sonnet 5 uses 0.1x. The older Sonnet 4.6 has a batch rate of $1.50 / $7.50.

**Batch $2 / $10: Claude Opus 5.6 and 5.5.** Both have 0.05x hits at $0.20. In fast mode, the premium option for faster output, each costs $8 input and $40 output.

**Batch $2.50 / $12.50: Claude Opus 5, 4.8, 4.7, 4.6 and 4.5.** All five fall in the 0.1x hit tier. Opus 5 offers fast mode as a research preview at $10 / $50.

**Batch $4 / $20: Claude Fable 5.2 and Mythos 5.2.** A 0.025x multiplier yields $0.20 hits, equal to the Opus 5.6 and 5.5 price despite the different multiplier.

**Batch $5 / $25: Claude Fable 5.1, Mythos 5.1, Fable 5 and Mythos 5.** The 5.1 models use 0.025x and charge $0.25 per hit, while Fable 5 and Mythos 5 use 0.1x.

Mythos 5.2, 5.1 and 5 are in limited availability. An organization requests access by applying to the Anthropic verification program that covers its use case, such as the Cyber Verification Program.